**Optibot Code Review: An Overview**

Optibot Code Review is a plugin listed in the Claude marketplace. It brings AI-powered code review directly into Claude Code. According to its listing, the plugin catches three kinds of problems before they ship: production-breaking bugs, business logic issues and security vulnerabilities.

The plugin can examine code in three ways, which its listing calls review modes. The first mode reviews local changes that have not yet been committed. The second compares the working branch against a base branch, such as main. The third analyzes a standalone diff or patch file, meaning a file that records a set of code changes.

Whichever mode is used, each review produces a summary of the changes along with inline comments at the file level, and it tracks the user's daily usage quota. The listing describes the feedback as line-specific, with file paths and actionable suggestions for fixes.

Beyond the reviews themselves, Optibot includes authentication management and integration with CI/CD (continuous integration and delivery) pipelines. A user can log in interactively with OAuth. For headless environments, where no person is present to complete an interactive login, API keys are available instead; GitHub Actions is one such environment. The API key route is how a team adds automated code review to its deployment pipeline.